**Q: First month of a Claude Cowork rollout: what's on the to-do list, and how do I know it's going well?**

Anthropic's guide "Deploying Claude across your organization" calls Month 1 the Evaluate phase and lists four actions for it: run a security review, identify 2-3 champion teams (the early adopters who lead the rollout), install pre-built plugins, and connect 1-2 core systems. The target is for champions to reach Level 1 of the guide's adoption levels, familiarizing themselves with Claude Cowork; connected systems are what make that level possible. Two signs show that the phase is on track. Champions start reporting back use cases, and the first "this saved me an hour" moments appear.